**Q: When the campaign-plan skill suggests a channel, do I get any reasoning, or is it only a list of names?**

A: You get reasoning and some practical detail. The campaign-plan skill in Anthropic's Marketing plugin tells Claude to recommend channels based on the audience and the goal. For each channel in the brief's Channel Strategy section, Claude is instructed to explain why it fits the audience and objective, to recommend content formats, and to estimate the effort level as low, medium, or high.

A fourth item is conditional. The skill asks for a suggested budget allocation for the channel only if the user provided a budget.